**Following work that was handed to a helper agent**

Rafael's code-review agent, built on the Claude Agent SDK, delegates chunks of a large repository to helper agents. When a review goes wrong, he wants to see what each helper did without matching timestamps across separate records, and he has begun designing his own correlation IDs.

Agent SDK tracing already connects them. When an agent spawns a subagent through the Agent tool, that call is traced like other tool calls, with a `claude_code.tool.execution` span for the execution. The subagent's own `llm_request` spans (Claude API calls) and `tool` spans (tool invocations) nest under that execution span. The whole delegation chain therefore appears as one trace, and Rafael can expand the Agent tool call to read the helper's steps.

He needs `CLAUDE_CODE_ENABLE_TELEMETRY=1`, `OTEL_TRACES_EXPORTER=otlp`, `CLAUDE_CODE_ENHANCED_TELEMETRY_BETA=1` and an OTLP endpoint. This OpenTelemetry tracing is in beta, so span names may change between releases.